**Not burning a round on a bad day**

Errors or sluggish responses can waste a pricey eval pass on a Claude-powered app, and in an unattended run nobody is there to notice. For the price of one case, eval hill-climbing checks first: that case's errors and latency are held up against the baseline's, and the round waits if they look worse. The config premise probe and the resolved-scope printout follow the same economics, never using more than one case to protect a pass that pays for every case. This particular gate is the canary.